The tool use announcement that Anthropic published for the Claude 3 models on May 30, 2024 paired each use case with an example. Claude could pull names, dates, and amounts from invoices to reduce manual data entry, and let teams self-serve actions like "cancel subscription" with simple commands. Other examples were answering customer inquiries in support chatbots, saving time and minimizing errors in data entry or file management, and using Claude subagents to find the optimal meeting time based on attendee availability.